**Needing both agent memory and an AWS endpoint**

An agent that must keep memory between sessions can have it on Claude Platform on AWS, as long as Anthropic runs the container. Point the Claude Managed Agents (beta) session at a `cloud` environment and the `memory_store` resource attaches normally; that is equally true on Claude Models on Google Cloud (Anthropic managed). Pair the same memory store with an AWS environment whose tools execute on your own infrastructure, and the create call for the session is rejected. The deciding value is `config.type`: `"cloud"` permits it, `"self_hosted"` on AWS does not.